**My GitHub token needs replacing, but a Claude Managed Agents session that uses it is still running. I assume I have to kill the session and start over?**

No, you can keep it. Claude Managed Agents (beta) gives you two management operations on a session that already exists. You can list the GitHub repository resources attached to it, meaning the repositories mounted in its sandbox, and you can rotate the authorization token of any of them. Listing gives you each resource's `id`, and you use that `id` to send an update carrying the new `authorization_token`. A fresh session is needed for a different job: changing which repositories are mounted. Swapping a token works on the running session.